An accountant-turned-developer is writing an autonomous expense categorizer on a Windows desktop. He keeps a Linux terminal open for command-line tools but normally launches his scripts from the Windows side, and he wonders whether that split will matter.

It does for Claude Managed Agents (beta) when he authenticates through Anthropic's `ant` CLI. On Windows, he can install `ant` inside Windows Subsystem for Linux (WSL) using the curl command, then sign in there:

```bash
curl -fsSL https://platform.claude.com/install/ant.sh | sh
ant auth login
```

Once the sign-in has been done inside WSL, the code should run inside WSL too, so that it finds that sign-in. For the expense categorizer, this means starting the script from the same WSL setup where he ran `ant auth login`, and dropping the habit of launching it from Windows.